Record the current limit, then replace it with `0`: those two moves turn off idle cleanup (deletion of idle sessions' `/workspace` files) for a rollback of self-hosted Claude Managed Agents. The value to record is the one in the new release's files. A Docker Compose operator then sets `CMA_SANDBOX_WORKSPACE_KEEP=0` in the old `.env` and in the new `.env`. A Kubernetes operator goes through the sandbox values files of both releases and, in every file that sets it, changes `dispatcher.retentionDays` to `0`.